**Are Claude Enterprise smart reports just a cost dashboard?**

No. Cost is one part of a smart report, but the feature also surfaces what a team actually gets done with Claude. According to Anthropic, which made smart reports generally available for Claude Enterprise on October 28, 2026, the reports show ambitious work that teams are doing and how Claude made it possible. They then go a step further and show how to turn that work into repeatable workflows, so that the rest of the organization can do it too. A report therefore pairs the output of a team with what that output costs, and adds a path for spreading the practices that work.